Two customers told Dmitri, the on-call engineer at a property-management software company, that Claude sometimes fails to pull up their tenant ledgers. He has been scrolling through raw logs to work out how widespread the trouble is.

His company's integration is an MCP connector, which points Claude at an MCP server that the company builds and hosts. Because the connector is listed in Anthropic's directory, it has a dashboard in the developer portal. That dashboard shows server health, usage by product and by tool, and an error breakdown.

Dmitri can start with server health to see the overall state of the server, move to the error breakdown to see the failures, and then check usage by product and by tool to judge how heavily the ledger lookup is used. This dashboard is for connectors that have a directory listing.